**tres-cost-basis**

`tres-cost-basis` is the skill in the TRES Finance Plugin for Claude Code that manages cost basis calculation in TRES Finance. It can check the status of the calculation, trigger a recalculation and review financial issues. It can also view or change the cost basis strategy, for which the listed options are FIFO, LIFO, AVG, MAX_GAINS, MAX_LOSSES and FIFO_IMPAIRMENT.